`mcp-tunnel` is the name that Helm commands use in the Claude Enterprise MCP tunnel leak response, together with `values.yaml`. An install with another name substitutes that name in each of its steps and commands. Docker Compose commands run in the install's deployment directory. Installs managed with Argo CD or `kubectl apply`, Kustomize included, follow the Helm instructions wherever their tool has none of its own. These defaults hold unless a step says otherwise.